A new hire on a trivia-night app assumes that once Claude has distilled old game-host chats into tidy memory, the raw chats vanish automatically, so she removes "delete old transcripts" from the maintenance backlog.

That task should go back. The distilling step is a dream, a research preview feature of Claude Managed Agents that reads a memory store and past sessions and produces a new store. Dreams are not eligible for zero data retention (ZDR), with one exception: self-hosted Managed Agents under Legacy ZDR. Sessions are stateful resources, and their transcripts persist until the developer deletes them.

A dream never deletes or modifies its inputs, and the session that runs its pipeline is archived, not deleted, when the dream ends. Timing matters for cleanup: deleting an input session while the dream is `pending` or `running` makes it fail with `input_session_unavailable`.